Before an engineering team at a healthcare company adds an AI teammate to Slack, its general counsel asks one question: does Anthropic's agreement for handling patient data extend to this product?

As of Anthropic's September 14, 2026 article on healthcare use, it did not. Claude Tag (beta), which brings Claude into Slack as a teammate, was not yet covered by Anthropic's Business Associate Agreement (BAA). Several healthcare organizations were using it anyway, and they did so within a clear limit. They ran Claude Tag in channels and with connectors that never touch protected health information (PHI). For the counsel's decision, that means looking at two things: which channels Claude Tag would be enabled in, and which systems its connectors would reach.